**Confirming a cron expression after creating a deployment**

A cron expression and time zone are easy to mistype, and Claude Managed Agents (beta header `managed-agents-2026-04-01`) returns a way to check them. The reply to a CreateDeployment request lists the deployment's next fire times, which can be compared with the intended schedule; they arrive in `schedule.upcoming_runs_at`. Two more fields come back in that reply, named `status` and `paused_reason`. A deployment here means the object that fires agent sessions on a schedule.